Nine rounds of tuning left a research-paper digest agent on the Claude API almost where it started. Its developer is drafting a closing note and looking for a flattering way to phrase the sliver of gain.

For a `/claude-api hillclimb` run, which iterates against a fixed eval, an honest "this didn't move the needle, here's what I'd try with more budget" is more useful than a dressed-up marginal gain. The report lists the remaining levers proactively and concretely, for example:

- `effort=medium` looked promising on latency, but the prompt wasn't re-tuned for it.
- The `summarize` tool description is still vague.
- The judge, the model that grades outputs, could move to `claude-sonnet-5-6`.

The list also includes anything that seemed to need a bigger change than the agreed target allowed, so the owner doesn't have to ask whether options remain.